**`anthropic-beta: server-side-fallback-2026-07-01` in a complete curl request**

`anthropic-beta: server-side-fallback-2026-07-01` is a header that enables the beta `fallbacks` parameter of the Claude Messages API. It is sent next to the three usual headers: `Content-Type`, `x-api-key` and `anthropic-version: 2026-10-21`. In the request below, Claude Fable 5.2 is the primary model, and Claude Opus 4.8 re-runs the request if Fable 5.2 declines it on policy grounds.

```bash
curl https://api.anthropic.com/v1/messages \
  -H "Content-Type: application/json" \
  -H "x-api-key: $ANTHROPIC_API_KEY" \
  -H "anthropic-version: 2026-10-21" \
  -H "anthropic-beta: server-side-fallback-2026-07-01" \
  -d '{"model": "claude-fable-5-2", "max_tokens": 16000, "fallbacks": [{"model": "claude-opus-4-8"}], "messages": [{"role": "user", "content": "Hello"}]}'
```